Rafael is chasing a race condition that shows up once in fifty runs. He wants Claude Code to reason more deeply about it, and he wants to read that reasoning, but the screen shows only answers. He assumes there is a setting he never enabled.

The feature he is looking for is extended thinking, and it is on by default in Claude Code. The reasoning is hidden in the normal view. Pressing Ctrl+O switches to the verbose transcript, where he can read it.

Depth is adjustable too. The `/effort` command dials it up or down:

```
/effort
```

Deeper thinking adds latency. That wait is worth it for tricky debugging like Rafael's race condition, or for architecture decisions. He can dial it back down with the same command afterward.